Claude Tag billing depends on where the conversation with Claude happens in Slack. Work started by tagging @Claude in a channel is billed to your organization rather than to you. A direct message with Claude is billed to your own Claude account instead. Claude Tag is Anthropic's Slack integration and is in beta for the Team and Enterprise plans.